**Q: I came across something called Novasol in the Claude marketplace. What is it?**

Novasol is a plugin for Claude, listed in the Claude marketplace on claude.com under the tagline "Search holiday homes across Europe". Its listing describes the service this way: "NOVASOL helps travelers discover holiday homes, holiday apartments, and vacation destinations across Europe." In practice, a traveler adds the plugin to Claude and then looks for a place to stay by describing the trip in a conversation. The listing page carries an "Add to Claude" link for that purpose. The plugin's scope is search for self-catering holiday rentals, so it is a way to find a property and does not take bookings or payments.